An engineer at an agricultural software firm calls Claude Sonnet 5 on Amazon Bedrock to recommend crop rotations. Harder questions take longer, so she suspects the model is working things out, yet no readable working-out appears in the reply.

This is expected. On current Claude models such as Claude Opus 5 and Claude Sonnet 5, thinking runs as adaptive thinking, in which Claude decides how much reasoning each request needs. It is on by default, and these models omit the reasoning text unless it is requested. To see it, she sets `display` to `summarized` in her Python code:

```python
additional_model_fields["thinking"] = {
    "type": "adaptive",
    "display": "summarized"
}
```

Each response should then contain reasoning content along with the final text. The exception is a `redactedContent` field, which means thinking ran but was flagged by safety systems and is encrypted.